**Your own spending can halt requests that Acme pays for**

Acme has plenty of credit and is far below the spend cap it set for your app, yet its requests are being refused. One explanation lies on your side: your organization reached its usage tier's monthly spend cap, after which the Claude API turns down every request from your organization. Acme's billed usage didn't push you there, because customer-billed usage isn't counted toward that cap. With Linked billing, in beta under Claude Platform OAuth, the relevant error is `enforced_spend_limit_reached`.